**Reproducing a launch crash on purpose**

Sofia, a QA tester, wants to see whether a startup crash in Claude Code happens again in her terminal. The trouble is that after a crash Claude Code opens the next session in the classic renderer, so her second attempt tests the wrong display.

The display she wants is fullscreen rendering, a research preview mode that draws on the terminal's alternate screen buffer. The environment variable `CLAUDE_CODE_NO_FLICKER=1` suits her test for two reasons. With it set, Claude Code renders that session fullscreen even after a failed start. Claude Code also leaves that session out of its count of failed starts, the count that keeps a machine in the classic renderer after two failures.

```bash
CLAUDE_CODE_NO_FLICKER=1 claude
```

She can repeat this launch without adding to the count.